**Asking for help with an MCP server**

Asking "help me build an MCP server" is enough to begin a guided workflow for creating a Model Context Protocol (MCP) server that works with Claude. A developer who prefers an explicit command can invoke the entry skill directly instead:

```
/mcp-server-dev:build-mcp-server
```

Both the request and the command lead into the workflow of the MCP Server Dev plugin, listed in the Claude plugin marketplace.